**One process per end customer for Claude Code and the Claude Agent SDK**

Serving two end customers with Claude Code or the Claude Agent SDK takes two processes if each customer's requests are to be attributed correctly. These tools send a customer's user profile ID (a `uprof_` value) through a custom header, and custom headers are process-wide. A claude.ai login is the wrong credential here; use one from the organization where the profile was created. Amazon Bedrock users should go to their Anthropic account team rather than set the header. Otherwise, the header to add is `anthropic-user-profile-id`.